# Where Errors Surface in the Anthropic Go SDK

Go programs that call the Claude API through the Anthropic Go SDK meet errors in different places depending on the call.

**Ordinary requests.** `client.Messages.New` returns a message and an `err`, so the check comes right after the call.

**Starting a stream.** A stream delivers a response as a series of events. `client.Messages.NewStreaming` takes a context and an `anthropic.MessageNewParams`, just as `New` does, yet its only return value is the stream. There is no `err` on that line to test.

**Inside the stream loop.** `message.Accumulate(event)` builds a full message out of events, starting from an empty `anthropic.Message{}`. It runs once for every event and gives back an error each time.

**After the stream loop.** When `stream.Next()` stops advancing, ask `stream.Err()` whether the stream failed.

```go
stream := client.Messages.NewStreaming(context.TODO(), anthropic.MessageNewParams{
	Model:     anthropic.ModelClaudeOpus5_6,
	MaxTokens: 1024,
	Messages: []anthropic.MessageParam{
		anthropic.NewUserMessage(anthropic.NewTextBlock("Explain tidal locking.")),
	},
})

message := anthropic.Message{}
for stream.Next() {
	event := stream.Current()
	if err := message.Accumulate(event); err != nil {
		panic(err)
	}
}

if stream.Err() != nil {
	panic(stream.Err())
}
```

**Handling tool calls.** When a response includes an `anthropic.ToolUseBlock`, a request from Claude to run one of the application's functions, two `encoding/json` steps can fail. The first parses the arguments of the matched block, `variant`, with `json.Unmarshal([]byte(variant.JSON.Input.Raw()), &input)`. The second serializes the function's output with `b, err := json.Marshal(response)`. Test both errors before passing `string(b)` to `anthropic.NewToolResultBlock(block.ID, string(b), false)`.